The progress invariant in the gap inventory prompt of Anthropic's Claude Code Migration Kit applies while parallel workers write their shards of the inventory: shard row counts must grow between polls. A worker whose count shows no growth for three minutes is treated as failed. Its rows are then recovered from the journal or from disk, and the stall is reported. The prompt tells Claude, "Stalls are yours to heal, not mine to notice."